**Q: All I have for Linear's MCP server is a fixed key. Must I fake an OAuth setup with a refresh block to store it?**

No, there's a credential type for this. In Claude Managed Agents (beta, header `managed-agents-2026-04-01`), `static_bearer` is for MCP servers that accept a fixed bearer token, such as an API key or a personal access token, and it needs no refresh flow. In Python, where `client` is the SDK client and `vault` is the end user's existing vault:

```python
bearer_credential = client.beta.vaults.credentials.create(
    vault_id=vault.id,
    display_name="Linear API key",
    auth={
        "type": "static_bearer",
        "mcp_server_url": "https://mcp.linear.app/mcp",
        "token": "lin_api_your_linear_key",
    },
)
```

The token is injected automatically when the agent connects to that URL during a session.